A developer may want `claude-opus-5-6` to author and run a multiagent workflow for every substantive task without asking first. Anthropic's orchestration mode example for the Claude API (Python) instructs exactly that while a system message confirms the mode is on. The instruction also says to lean toward adversarial verification, meaning a second wave of agents checks earlier findings, and to work solo only on conversational turns or trivial mechanical edits. Once a system message says the mode is off, the opt-in rule returns, so a workflow needs an explicit user request. The example calls this arrangement standing consent and writes it in the description of its custom `Workflow` tool.